**Org blocks unattended use. Impact on Claude Duet for Mac?**

You lose two features. When an organization blocks unattended use, computer use isn't available in Claude Duet for Mac, and folders aren't either. Computer use is the beta feature, off by default, in which Claude sees, clicks, and types in apps a member allows. Folders is the feature that lets Claude search and read files in folders a member adds under Settings > This Mac. The block removes both together, so members of such an organization can't fall back on folder access in place of app control.